After a merger, Ngozi supports one business unit on Microsoft Entra ID and another on Okta. She is writing token checks for the endpoints that hand out Claude Desktop settings and needs the right issuer, audience and signing keys for each.

Such an endpoint is a bootstrap server, and in PKCE mode it validates the access token that Claude Desktop sends. For Entra tokens at version `2`, it expects `iss` to be `https://login.microsoftonline.com/TENANT/v2.0` and `aud` to be the client ID, with the JWKS (signing key set) at `https://login.microsoftonline.com/TENANT/discovery/v2.0/keys`. For an Okta custom authorization server, `iss` is `https://YOUR_DOMAIN.okta.com/oauth2/AUTH_SERVER_ID`, `aud` is the audience configured on that authorization server, and the keys are at `<issuer>/v1/keys`.